**Where does the Claude Code course cover hooks and permissions?**

*A teammate told me that hooks get their own section in Claude Academy's "Claude Code in action" course, separate from the CLAUDE.md material. I can't find a section with that name. Am I looking in the wrong place?*

Hooks are a lesson in that course, not a section. The "Hooks" lesson sits inside the section called "Configure Claude", the same one that holds the CLAUDE.md lesson. "Configure Claude" has four lessons, listed in this order:

1. "A CLAUDE.md that follows"
2. "Verification skills"
3. "Permission modes"
4. "Hooks"

For permissions, open "Permission modes", the third lesson of "Configure Claude", directly before "Hooks".